**`type` is the one field every Inference hooks block guarantees**

`type` is never `null` on an Inference hooks content block, and on a block of an unrecognized kind it is the only guaranteed field. Such a block must not cause the AI security server to reject the request, though a policy may inspect whatever else it contains. On known blocks, three more fields are never `null`: `text` on a `text` block, plus `content` and `is_error` on a `tool_result`. `tool_info` is omitted where it doesn't apply, never `null`, and the remaining fields can be `null` when unknown. Inference hooks are for Claude Enterprise organizations only.